A weather-data company manages its own encryption key, and a network change last week made that key unreachable. Ever since, its transcript sync fails on page after page with wording that promises a quick recovery. The developer looks for a "key problem" field in the response and finds none.

No such signal exists in the Compliance API. In organizations that use customer-managed encryption keys, `GET /v1/compliance/apps/sessions/local/{session_id}/messages` returns this 503 for every page containing content that the key cannot decrypt:

```text
Captured content is temporarily unavailable. Try again shortly.
```

Causes include a key that was disabled, revoked, destroyed or cannot be reached, and the error lasts as long as the key cannot be used. The text is identical to the ordinary transient case, and an unusable key is never reported as `not_captured`. The only sign that the key is responsible is that the error keeps recurring for that organization.